# Troubleshooting: an MCP tool is missing from `tools/list` over Streamable HTTP

**Symptom.** An MCP server defines a tool, yet a client connected over the Streamable HTTP transport does not show it in the `tools/list` result. The server's other tools appear normally, and the same tool may still show up for a client connected over stdio.

**Possible cause.** The tool's `inputSchema` contains an invalid `x-mcp-header` value. This property, defined in SEP-2243 (created 2026-02-04, Final; the current MCP specification supersedes it where they differ), marks a parameter to be mirrored into an HTTP header. A Streamable HTTP client MUST reject any tool definition in which such a value breaks the constraints, and rejection means leaving that tool out of `tools/list`. Dropping only the bad tool keeps the valid ones usable.

**Why stdio can differ.** Servers are free not to use `x-mcp-header`, while clients MUST support it and mirror the annotated values. Clients on other transports, stdio among them, MAY ignore the annotations altogether.

**Diagnosis.**

1. Read the client's logs. A rejecting client SHOULD log a warning giving the tool name and the reason.
2. Look for an empty value such as `"x-mcp-header": ""`.
3. Look for control characters, notably `\r` or `\n`, and confirm that each value fits the HTTP field-name token syntax `1*tchar` from RFC 9110 Section 5.1.
4. Compare all values in that tool's schema while ignoring case. `TenantId` and `tenantid` count as duplicates.
5. Check the annotated parameter's type, since only integer, string and boolean qualify.

**Fix.** Correct or remove the offending annotation on the server, then request `tools/list` again.